**Searching the settings for a switch that isn't there**

Arjun signs in to Claude Code Desktop with his Claude account and runs it inside Ubuntu on WSL 2, on his Windows PC. He wants to type a command in the app's built-in shell and can't find it. He has gone through every settings page looking for a toggle.

In a WSL session, a Code tab session running inside a WSL 2 distribution, the integrated terminal may be missing. Connectors may be missing too, and a session can lack one or both. Settings won't help, because neither the terminal nor connectors can be turned on for a WSL session there.

For someone like Arjun who uses a Claude account, the step to take is to update Desktop. People who use a third-party provider have separate guidance, under which the **Connectors** entry in WSL sessions becomes usable from Claude Desktop v7.37095.0.